Six students share one Linux lab machine, each with a separate account. Wei leaves connections to his MCP servers open there and wonders whether a classmate could send commands through them.

With the MCP Inspector's mcpdo tool (v2), an ordinary classmate cannot. mcpdo keeps connections in a background daemon, `mcpdod`, reached on Unix through a socket in the daemon directory (default `~/.mcp-inspector`). That directory is created with mode `0700`, or tightened to `0700` if it already exists. It is owned by Wei and must be a real directory rather than a symlink. The socket and the lock file inside it are `0600`, so other non-root users cannot reach the socket.

Two parties still can: root, and any process running as Wei himself. He also cannot replace the directory with a symlink into another folder, since a real directory is required.